**Where does the drop option go in a Python SDK call: top level, or inside `thinking`?**

It's nested inside `thinking`, under `block_binding`, and the call goes through the beta namespace with the `thinking-binding-controls-2026-08-01` header. This request to Claude Opus 5.6 tells the Claude API to remove any thinking block that fails the prefix check (a block whose earlier `system`, `tools`, or messages changed) instead of rejecting the request:

```python
client = anthropic.Anthropic()

response = client.beta.messages.create(
    model="claude-opus-5-6",
    max_tokens=16000,
    thinking={
        "type": "adaptive",
        "block_binding": {"prefix_mismatch_behavior": "drop_block"},
    },
    messages=[{"role": "user", "content": "Is 391 a prime number?"}],
    betas=["thinking-binding-controls-2026-08-01"],
)

print(len(response.input_transformations or []))
```

The last line counts the transformations, and a first turn like this one prints 0. The setting covers this request alone, and dropping blocks can cost more even though they aren't billed.